**Q: Can Claude ask for just the clickable stuff inside one form instead of the entire page tree? Using the browser use tool.**

Yes. `read_page` in `browser_toolset_20260801` has three optional inputs that scope the accessibility tree your executor returns:

- `filter`: leaving it out means every visible element, `"interactive"` means only visible interactive elements, and `"all"` adds elements outside the viewport.
- `depth`: this caps how deep the tree goes. The default is 15 and the minimum is 1.
- `ref`: this restricts the read to the subtree of one referenced element.

If the form was tagged `[ref_2]` in an earlier read, a call could set `filter` to `"interactive"` and point `ref` at that element, which yields the form's visible interactive elements. The API doesn't enforce the `depth` minimum, so validate it yourself.